**Someone left `clear_at` in our Claude request code with no comment. What feature is that, and what does it need in order to work on Bedrock?**

`clear_at` belongs to turn-scoped system messages, and using it requires the beta `mid-conversation-system-clear-at-2026-08-21`. On Amazon Bedrock, you pass that value as a beta, and the same applies on Google Cloud Vertex AI.

Turn-scoped system messages are in beta on all five platforms: the Claude API, Claude Platform on AWS, Bedrock, Vertex AI and Microsoft Foundry. They work on the same models as mid-conversation system messages, such as Claude Opus 5.6, Claude Sonnet 5.5 and Claude Haiku 5.5, and not on Claude Sonnet 5. Check both the model and the beta value in that code.